**Q: Am I right that Saypage's funnel-review skill sets up a new keyword funnel and pulls in my sales figures by itself?**

No on both counts. In the Claude marketplace listing for the Saypage plugin, `funnel-review` reviews and optimizes keyword funnels that are already running, and the sales it looks at are the ones that you report. A keyword funnel here is the path that starts with a Reel and continues through a keyword comment and a direct message (DM) to a page. The skill follows each funnel from the Reel's views to comments, DM taps, links sent, page visits and your reported sales. It also compares funnels with each other.